A seller has two jobs around a meeting with a customer or prospect: getting ready beforehand and recording the results afterwards. Asking Claude "what should I know before talking to [company]" or "prep me for my call with [company]" covers the first, while "log my call with [company]" or "update Common Room after my meeting" covers the second. All four phrasings activate the same skill, which works from Common Room signals: call-prep, part of the partner-built Common Room plugin.